**The sandboxed Bash tool prompt and network hosts**

The prompt for Claude Code's sandboxed Bash tool stopped listing allowed network hosts in version 2.1.243. The purpose of the change is that Claude attempts network requests instead of assuming that unlisted hosts are blocked. The user can then approve new hosts.